"Run," "compute" and "execute" are the kinds of explicit requests that lead Claude to use the Claude API's code execution tool. On a supported model such as `claude-opus-5-6`, Claude otherwise judges for itself whether code is worthwhile, so a borderline prompt may be answered directly. Asking outright, for example with "run code to verify this," is the way to get code run in such cases. The tool must also be present in the request's `tools` list.